**I'm new to this API. Regular members of our organization sometimes ask for a colleague to be invited. Can I see who they asked for?**

You can. The Compliance API lists your tenant's activities at `GET /v1/compliance/activities`, and the activity type you want is `end_user_invite_requested`. It records that a non-admin member submitted an invite request for a new organization member. The address of the person to be invited is in `invitee_email`, and the record also has an `actor` field plus optional `id`, `created_at`, `organization_id` and `organization_uuid`.

To fetch only these records, filter by type:

```
GET /v1/compliance/activities?activity_types[]=end_user_invite_requested
```

Results are paginated, and a page can hold fewer than `limit` activities while `has_more` is `true`, so keep paging until `has_more` is `false`.